**Context rot and prefill latency follow window contents**

Context rot is the decline in a model's ability to accurately recall information from its context as the number of tokens there increases. Both context rot and prefill latency scale with how much is actually in the window, not with the window's limit. Keeping an agent's working set lean therefore remains worthwhile on 1M-token models such as Sonnet 4.6 and Opus 4.6, even when the hard limit is far off. The Claude API supports this with tool-result clearing, compaction and the memory tool.